The nightly cleanup script at a crossword publisher treats any puzzle-building agent that stopped over cost as dead, so it starts a fresh one and the half-finished grid is built again from nothing.

With session budgets in Claude Managed Agents (beta, header `managed-agents-2026-04-01`), that restart is unnecessary. A budget is a hard spend ceiling set when a session is created. A session that reaches it is paused, not terminated: it goes idle with a `stop_reason` of `budget_reached`, and its history and sandbox are preserved just as they are for any other idle session.

The script should look at `stop_reason` and leave `budget_reached` sessions in place. When an editor wants the puzzle finished, a session update that changes or removes the budget resumes the work that the budget paused. A changed cap must be strictly greater than what the session has already consumed at list rates.